**The `allowed-tools` field**

`allowed-tools` is a field in the frontmatter of a Claude Code skill. It lists the tools that are pre-approved for that skill, and pre-approval reduces permission prompts. The example-command skill in the example-plugin of Anthropic's `anthropics/claude-plugins-official` repository pre-approves four tools, Read, Glob, Grep and Bash, written as a bracketed list:

```yaml
allowed-tools: [Read, Glob, Grep, Bash]
```